**Q: Which tools does listener-creator allow?**

Four: Write, Edit, Read and Glob. The listener-creator skill in Anthropic's Email Agent Demo (in the claude-agent-sdk-demos repository) declares them in the frontmatter, the metadata block at the top of its `SKILL.md` file:

```yaml
name: listener-creator
allowed-tools: Write, Edit, Read, Glob
```

The skill's job is to create TypeScript listener files in `agent/custom_scripts/listeners/` that monitor email events and execute custom logic. The email operations those listeners carry out, such as archiving or starring a message, are not in the `allowed-tools` line. A listener performs them through methods on its `ListenerContext` object when a matching event occurs.